Lucía, a mobile developer, keeps two Claude Code sessions open on her laptop, one for the app and one for its backend. A note sent from the first appeared to go through, yet the second never got it. She wants to be told when that happens.

Claude Code 2.1.238 changed cross-session messaging, the feature that lets sessions message each other, to report two kinds of failed delivery. Sending to a session on the same machine that refuses inbound messages reports "refused" to the sender instead of a silent success. One setting that causes a refusal is:

```
crossSessionInbound: "refuse"
```

The second kind is dropped messages. A session whose inbox drops messages because of a rate limit or a full queue tells the sending session, instead of the messages vanishing silently. On 2.1.238, Lucía's first session learns of either outcome.